**My admin wants to know which policy is blocking shell access in my Claude Code plugin evals, but the error in the progress output is truncated. Where's the rest?**

When a managed settings key makes `claude plugin eval` refuse a Bash or PowerShell grant, the message finishes with `this machine's managed settings:` and the key's name. The per-run progress line cuts that ending off, so look elsewhere depending on how you ran the command.

Without `--json`, check the `NOTES` column of the summary table, where you'll see something like `sandbox.enabled is false`. With `--json`, open the JSON result and read the `error` field of the refused run. Send that key to your administrator.